**Q: I'm new to this plugin. Where does the estate brief get its picture of what a family's plan is supposed to do?**

It comes from the estate platform, for example Wealth.com. Step 2 of the estate-and-tax-brief skill in Anthropic's Claude for Financial Advisors plugin has Claude pull four things from there. The first is the plan structure: the trusts by name and type (such as a revocable living trust or an ILIT, an irrevocable life insurance trust), what each is supposed to hold, and who the plan says inherits what. The others are the key documents, any document-internal problems, and the balance sheet. The skill requires the plan's intent to come from the plan as the platform reports it, never from what a plan of that kind usually says.